**The fence around a Claude Code watch**

Claude Code's `/ship` command opens a pull request or merge request, reviews the change, and then keeps working on the pull request from your session. That ongoing work is a watch, and `/steward` starts one on a pull request that is already open. A watch runs inside a set of limits, which Claude's messages call "the fence".

The fence is most visible when it blocks something. `Claude Code did not run this` and `Not run · permission denied` both report that Claude attempted a step and was refused. The refusal can come from a limit on the watch or from one of your own rules or hooks. The same text appears when the watch had already ended.

Your session's configuration can also open gaps in the fence. A message that begins `In this session there's a way around` and continues with `the watch's limits`, `these limits`, or `my limits` says that a rule, a hook, a plugin, the sandbox, or a similar setting lets some commands through. The text that follows names the setting. Typing `/permissions` in a terminal session shows your rules, as do your settings files, and `/steward stop` ends the watch while you decide what to do.

A message of your own can affect the fence too. When the watch reports `is waiting. Claude's last turn` or `is still waiting on an error`, sending Claude a message retries at once, but it can lift the watch's limits for that turn. If the report says that a sign-in or access failed, look up the error above it and fix that first.

The fence does not mean that you approve every action. In auto mode, or where your rules or the sandbox allow a command, a watch can push commits or answer a reviewer before you see them. You can ask Claude to check with you first.